**Q: I'd like to brainstorm my next project with the scientific-problem-selection skill in Anthropic's Bio-Research plugin. What will I be asked at the start, and how long does that part take?**

The skill's Intuition Pumps workflow for generating research ideas opens with Phase 1, a set of discovery questions meant to take 5-10 minutes. The skill instructs Claude to ask about your general research area or field, and about what excites you most in science: building new tools, discovering fundamental principles, solving practical problems, or understanding dynamic processes. It also tells Claude to ask about your existing strengths, such as specific techniques or computational skills. Constraints are covered too: your time horizon, the resources available, and whether the project must connect to existing work or can start fresh.